Claude Managed Agents carries a HIPAA status of not eligible, and the status applies to all of its sub-features. Memory stores, the beta sub-feature that gives agents memory across sessions, are therefore not eligible either. The zero data retention (ZDR) status has an exception for self-hosted Managed Agents under Legacy ZDR, but that exception is stated for ZDR; the HIPAA status comes with no stated exception.